**Turning a multi-turn eval run into one cost figure**

A Claude API agent makes several requests per task, so no single response shows what a task cost. The agent function should return its decision, its turn count and the sum of costs derived from each response's `usage`. The eval accumulates these over every task, counts correct answers, and divides total spend by the task count. The result is cost per task. In this Python example, `adjudicate_fn` is the agent function being tested:

```python
total, correct, turns = 0.0, 0, 0
for claim in EVAL_CLAIMS:
    decision, cost, n = adjudicate_fn(claim)
    total += cost
    turns += n
    correct += decision == claim["expected"]
per_task = total / len(EVAL_CLAIMS)
```